**Slash commands in Zoom Team Chat: the Chatbot API model**

The Zoom plugin is a partner-built Claude plugin in Anthropic's knowledge-work-plugins GitHub repository, made for planning, building and debugging Zoom integrations. Its team-chat skill includes an example file, `examples/slash-commands.md`, titled "Slash Commands (Chatbot API)". A slash command here is a command that begins with a forward slash and that a user runs in Zoom Team Chat.

The example starts with where such commands come from and what they do. They are configured on the Zoom Marketplace app, and they trigger webhook events. A webhook is the endpoint at which the developer's app receives those events.

Four stages make up the life of a command in the skill's pattern. The developer first configures the command, written in the example as the placeholder `/yourcommand`, in the Chatbot feature settings. A user then runs it in Team Chat. The app's webhook receives `bot_notification`, or an equivalent event, carrying the command text. Finally the app parses the arguments and responds with a message card. The example's wording is "`bot_notification` (or equivalent)", so it does not present that name as the only possible one.

One of the pitfalls that the skill lists concerns scope. Commands are account-scoped, and the skill tells developers to make sure that they are testing in the right account. That warning bears on the second stage of the pattern, the moment when someone runs the command in Team Chat to try it out.